# After finding the cause of "bound to a different conversation"

The "bound to a different conversation" 400 error from the Claude API traces back to a change in content ahead of a thinking block. Once you've found it, two rules apply for preserved-thinking models such as `claude-haiku-5-5`. Stop making the change and send an update at the end of the conversation instead; otherwise new conversations can run into the error too. For each conversation that's already running, continue to send the `system` and `tools` values from its last successful request.